A developer of a field-service scheduling tool wants to review only the files that the agent saved in its notes folder. The same store also holds `/notes_backup/old.md`, which should stay out of the review. Her current script fetches everything and filters the paths by hand.

On Claude Managed Agents, those files are memories in a memory store, a set of text documents addressed by path that persists across sessions (public beta). The `path_prefix` parameter of `memories.list` scopes the listing, so the hand-written filter can go. The prefix should include a trailing slash: `"/notes/"` matches `/notes/a.md` but not `/notes_backup/old.md`.

In the Python SDK:

```python
for m in client.beta.memory_stores.memories.list(store.id, path_prefix="/notes/"):
    print(m.path)
```

The slash marks the end of the folder name, which keeps the similarly named backup folder out of the results.